# Design note: two resource checks in a Python MCP server

**Goal.** A Model Context Protocol (MCP) server built on the MCP Python SDK should accept only access tokens intended for it. The design uses two checks, and they examine different things.

**The SDK's check.** Authorization is enabled by passing `MCPServer` a `token_verifier` (your own `TokenVerifier` subclass, here `JWTTokenVerifier`) and an `auth` object, after which tools are registered with `@mcp.tool()`. `ISSUER` identifies the authorization server, and `MCP_SERVER_URL` is the URL that clients connect to.

```python
mcp = MCPServer(
    "Math",
    token_verifier=JWTTokenVerifier(),
    auth=AuthSettings.model_validate(
        {
            "issuer_url": ISSUER,
            "resource_server_url": MCP_SERVER_URL,
            "required_scopes": ["mcp:tools"],
            "validate_token_resource": True,
        }
    ),
)
```

With `validate_token_resource` on, the SDK refuses a token when `AccessToken.resource` isn't `resource_server_url`.

**What that check sees.** `AccessToken.resource` is filled in by the verifier. After `claims` has been verified and `scope = claims.get("scope")` has been read, the verifier returns:

```python
AccessToken(
    token=token,
    client_id=claims.get("client_id") or claims.get("azp") or "",
    scopes=scope.split() if isinstance(scope, str) else [],
    expires_at=int(claims["exp"]),
    resource=MCP_SERVER_URL,
    subject=claims.get("sub"),
    claims=claims,
)
```

`resource` comes from a constant here, while the other fields come from the token and its claims.

**The verifier's check.** Since `validate_token_resource` doesn't look at the token, PyJWT's `jwt.decode` call must keep its `audience=MCP_SERVER_URL` argument. Change that value if your authorization server puts its own identifier in the `aud` claim.

**Version constraint.** `validate_token_resource` requires version 2.2 of the SDK, and earlier versions ignore it. The install command sets that minimum, adds HTTPX2, and includes PyJWT's `crypto` extra, which RS256 signatures need:

```bash
pip install "mcp>=2.2" "httpx2>=2.5" "pyjwt[crypto]>=2.14"
```